About six minutes and eight questions: that is the size of the last assessment a teacher meets when finishing the pK–12 AI course on Claude Academy. A learner planning time for it can go by the listed duration of 6 min. The assessment is the final Course Quiz of AI Fluency for pK–12 Educators.